**Q: All I have for a publicly shared Datadog dashboard is its token. Can the API look it up from that? And where do dashboard lists live?**

The token is what the lookup takes. A shared (public) dashboard is fetched by token, and dashboard lists have their own v1 path. The datadog-api skill in Anthropic's claude-tag-plugins repository documents both calls:

```
GET /api/v1/dashboard/public/{token}
GET /api/v1/dashboard/lists/manual
```

The first returns the shared dashboard that matches `{token}`, and the second returns the dashboard lists. Keep the second distinct from `GET /api/v1/dashboard`, which lists the dashboards themselves as lightweight summaries under `dashboards[]`.